A first-window prompt is the separate instruction set that Claude receives at the very start of a task spanning multiple context windows. Its job is groundwork: Claude writes tests and creates setup scripts, which together form a framework for the rest of the task. Later context windows get a different prompt that has Claude iterate on a todo-list. Anthropic's prompting guidance for current Claude models, including Claude 4.6 and later models and Claude Haiku 4.5, recommends this split for work that runs across several windows.